The request-level form of `cache_control`, set beside `messages` instead of on a block, is how each turn of a Claude message thread gets cached. Message threads are a Messages API beta (header `message-threads-2026-08-12`) that stores the conversation server-side so that later requests send only new messages. The API attaches this breakpoint to the last cacheable block in the `messages` of whichever request carries it. It belongs to the thread's fixed fields, which have to stay the same from request to request, so it goes on the create request and on every continue request.